**Organization settings > Tunnels** in claude.ai (https://claude.ai/admin-settings/tunnels) is where an Owner opens the page of a Claude Enterprise MCP tunnel. Owner here means either the Owner role or the Primary Owner role. On the tunnel's page, the Owner creates a new connect token under **Connect tokens**. The connect token is the credential that the tunnel client reads at startup. Every token needs a name of its own, so the Owner adds the date to the name.